The `tools` list of a Claude Managed Agents agent (beta) can hold the built-in `agent_toolset_20260401` and an `mcp_toolset`, which refers to a Model Context Protocol server declared in `mcp_servers`, side by side. In this Python fragment, `default_config` enables the built-in toolset under the `auto` permission policy, and `configs` switches off both web tools. With `auto`, a call can pause for approval. If nobody is watching the run, answer `deny`, and never answer `allow` to every paused call.

```python
tools=[
    {
        "type": "agent_toolset_20260401",
        "default_config": {"enabled": True, "permission_policy": {"type": "auto"}},
        "configs": [
            {"name": "web_fetch", "enabled": False},
            {"name": "web_search", "enabled": False},
        ],
    },
    {"type": "mcp_toolset", "mcp_server_name": "my-tools"},
],
```